# Code Review: Summarizing a New Workspace in Python

This function receives the parsed JSON body of a Claude API Create Workspace response (`POST /v1/organizations/workspaces`), a `BetaWorkspace` object.

```python
def summarize(ws):
    archived = "archived_at" in ws
    storage = ws["inference_data_privacy"]["safeguards_storage"]
    return ws["name"], archived, storage["external_storage_id"]
```

**Archive check.** Testing for the key gives the wrong answer. `archived_at` is `null` when the Workspace is not archived and an RFC 3339 datetime string when it is, so compare the value. `created_at` uses the same string format for the creation time.

**Optional object.** `inference_data_privacy` comes back only if the request sent `efs-2026-10-01` in the `anthropic-beta` header. When present, it includes `safeguards_storage` even without External Storage enabled, but `human_review` and `transcripts_storage` depend on their features being enabled.

**Storage variants.** `safeguards_storage` says where data retained by Anthropic's safeguards systems goes, and only the `external` variant has an `external_storage_id`, naming the destination. With `internal`, the data goes to Anthropic's storage or, on a cloud provider's platform, to that provider's storage. The third type, `none`, is exclusive to this field and means the organization's zero data retention applies, even if External Storage is still attached. A recently changed value may not be in effect yet.

**Identification.** Return `id` alongside `name`. `display_color`, the hex code representing the Workspace in the Anthropic Console, is available too, while `type` is always `"workspace"` and adds nothing to a summary.

```python
def summarize(ws):
    privacy = ws.get("inference_data_privacy", {})
    storage = privacy.get("safeguards_storage", {})
    return {
        "id": ws["id"],
        "name": ws["name"],
        "created_at": ws["created_at"],
        "archived": ws["archived_at"] is not None,
        "safeguards_type": storage.get("type"),
        "external_storage_id": storage.get("external_storage_id"),
    }
```